**Q: If agents re-score risks and flag vendor terms, who signs off? And does ISO certification come into it?**

People sign off. Jason Clinton, Anthropic's Deputy CISO, writes in his CISO's guide to agentic AI that human accountability is part of the workflow, because deliberately accepting risk is an act performed by humans with the authority to accept it. He says that with ISO 42001 or something like it, backed by a live risk register and an executive risk council, the agents' output lands somewhere. Re-scores reach the people who can accept them, and flagged vendor terms reach the people who negotiate them. For an organization that already has ISO 27001, Clinton notes that adding 42001 is often an incremental addition with the current auditor.